**What an unsent `user.tool_confirmation` costs in Claude Managed Agents**

`user.tool_confirmation` is the client's answer to a tool call that Claude Managed Agents has paused because the tool-use event carried an `evaluated_permission` of `ask`. Until that answer is sent, the call keeps waiting, and the wait is indefinite. A second effect depends on the setup: without async tools, the paused call also blocks new messages to the session, which is the individual agent run. Runtime code avoids both problems by answering when the tool-use event arrives.